Charting data with Claude and asking it to flag surprises applies beyond academic surveys. In the Claude app, on web or desktop at claude.ai, the approach works on any data a user is about to write about. Examples include results before a report and exported analytics before a status doc. The user uploads the CSV, asks for a chart, and adds "flag anything that surprises you" to get interpretation with it, then checks the flagged patterns.